**Which ID lands in `agent_id` on a Claude Managed Agents workload grant? Any exceptions?**

Normally it's the ID of the agent making the call, such as `agent_011CYm1BLqPXpQRk5khsSXrs`. Anthropic sets this claim in the workload authorization grant, the short-lived JWT that your OAuth authorization server exchanges for an MCP access token (beta, available by request). Two cases differ: for an inline agent or an outcome evaluation, `agent_id` holds the ID of the session's agent. Keep that in mind if you narrow a customer's access by `agent_id`, since calls in those cases arrive under the session agent's ID.